**The pyright-lsp Plugin for Claude Code**

Anthropic's GitHub repository `anthropics/claude-plugins-official` holds the company's own plugins for Claude, along with the `claude-plugins-official` marketplace for Claude Code. Its `plugins` folder contains the internal plugins that Anthropic develops and maintains, and pyright-lsp is one of them.

The pyright-lsp plugin is a Python language server for Claude Code. The server in question is Pyright, and the plugin's README names two things that it provides: static type checking and code intelligence.

Two file extensions are listed as supported, `.py` and `.pyi`, and the README names no others.

The plugin and the tool behind it live in different places. While pyright-lsp is kept in Anthropic's repository, Pyright has a GitHub repository of its own, `microsoft/pyright`. Pyright is also published in two package registries, npm and PyPI, and the package is called `pyright` in both. The plugin's README links to all three locations under the heading "More Information":

- Pyright on npm: https://www.npmjs.com/package/pyright
- Pyright on PyPI: https://pypi.org/project/pyright/
- The GitHub repository: https://github.com/microsoft/pyright

Three similar names are therefore worth keeping apart. The name pyright-lsp refers to Anthropic's Claude Code plugin, `pyright` is the package name on npm and PyPI, and `microsoft/pyright` identifies the GitHub repository for Pyright itself.